Kwame's chat client talks to a dozen Model Context Protocol (MCP) servers across his university. After he updated it, prompts from the newer servers load fine, but those from an older library server are rejected because his parser cannot find the label saying what kind of result it received.

That label is `resultType`, a field of `GetPromptResult`, the result of a `prompts/get` request. It tells the client how to parse the result object. Servers implementing MCP protocol version 2026-07-28 MUST include it. Servers on an earlier protocol version do not send it, so the specification sets a backward-compatibility rule: when a client receives a result without `resultType` from such a server, the client MUST treat the absent field as `"complete"`.

Kwame's fix is to read the library server's unlabelled result as if it contained `"resultType": "complete"` and then process its `messages`.